During a hackathon, a game studio built an internal MCP (Model Context Protocol) server for its build farm, and several tools were left with no explanatory text. A developer now wants a Claude agent to use all of them.

Claude Managed Agents (beta) lets a self-hosted sandbox worker expose such a server by declaring each tool as a custom tool, one executed by the developer's own code. Every custom tool needs a `description`, and an empty one does not qualify. Wrapped MCP tools get no exemption. The studio can write the missing text, or fall back to the tool's name when mapping fields, as this Python function does:

```python
from typing import Any, cast
from anthropic.types.beta import BetaManagedAgentsCustomToolParams
from mcp import types

def to_custom_tool(tool: types.Tool) -> BetaManagedAgentsCustomToolParams:
    return {
        "type": "custom",
        "name": tool.name,
        "description": tool.description or tool.name,
        "input_schema": cast(Any, tool.inputSchema),
    }
```

The `or tool.name` clause fills the field whenever the server supplies nothing.